Harness, task, and effort level each influence how often Claude Fable 5.2 starts subagents. Anthropic's tests found that it rarely started one on short tasks with a minimal subagent tool, while it delegated readily inside an agentic coding product whose prompts invite delegation. At higher effort levels such as `xhigh` and `max` in an agentic coding product, Claude Fable 5.2 also used subagents to review its own work, something Claude Fable 5.1 did not do on those same tasks.